**I've got a packed afternoon and just installed a couple of Claude for Legal plugins. How much time does setup really take, and should I have anything ready?**

Plan on 10–20 minutes per plugin for the cold-start interview, which is the setup step that tailors a plugin to your team. It will ask you to point at seed documents, meaning examples such as a signed MSA, a playbook or a prior review memo, whichever fits that plugin. More seed material is better, so gather what you have beforehand.

If you can't spare that time today, there is a quick start option for people who want to be productive in 2 minutes and refine later.